After two regional bike-share operators merged, a rule written for one city's "Dispatch" team started affecting dispatchers in the other city. A month later someone relabeled the first team "Fleet Dispatch", and the rule quietly stopped covering them.

Both symptoms come from matching on names. The rule lives in an AI security server, the HTTPS service that returns allow or deny verdicts for Inference hooks, a feature limited to Claude Enterprise organizations. Each object in a request's `actor.groups` gives a group's `name`, and those names are neither unique nor stable. Two groups can carry the same name, so a rule matching `"Dispatch"` applies to every group called that. A name can change, and the rule then no longer applies to the renamed group. The developer should check for duplicate names before writing such a rule and update the rule whenever a group is renamed.